Mei, an Owner at a research lab, saved a startup script that installs the statistics tools her scientists need, yet Claude's sessions in their Slack channel still lack them. She finished only half of the job.

Setting up a Claude Tag environment happens on two different admin pages, and both steps take an Owner:

1. On the **Cloud environments** page in admin settings (claude.ai/admin-settings), add an organization-shared environment and fill in its setup script, environment variables, and network access level.
2. Go to **Claude's access > Channels** and open the page for the scope, meaning a channel, a workspace, or **Slack** for the whole organization. On its **Advanced** tab, pick the environment in **Environment** under **Sessions**.

Mei still has to do the second step on the lab's channel. Afterward she confirms it in a fresh thread, because threads already underway keep their original environment.